While maintaining a coaching app's Android meeting screen, a developer finds two similar-looking ways to do the same job in Zoom's API reference, along with interfaces he has never seen before. He wonders whether the toolkit has moved on since the app was written.

The Zoom plugin, a partner-built Claude plugin in Anthropic's knowledge-work-plugins repository, covers this in its Android Reference Map under "Drift Signals to Watch", meaning signs that the Zoom Meeting SDK for Android is changing. It names two. The first is newly added `AI Companion`, `smart summary` and `avatar` interfaces. The second is legacy helper names retained with new parallel interfaces. His duplicate matches the second signal: an older helper name can still be present while a newer interface stands beside it. He checks both versions in the API reference at https://marketplacefront.zoom.us/sdk/meeting/android/index.html before editing his code.